For a statistics course, Ms. Okafor's tutoring app shows students what happened when Claude ran a Python script: the printed text, any error text, and the files that the script produced. Her first version squeezed all of it into one string.

The Claude Messages API keeps these parts apart in a `code_execution_result` object, one of the forms that the `content` of a `code_execution_tool_result` block can take. `stdout` and `stderr` are strings, and `return_code` is a number. The object's own `content` field is an array of `code_execution_output` items, each identifying a file by `file_id`. Her app should store the four fields separately, so that it can display them and rebuild the object for a later `POST /v1/messages` request.

```json
{
  "type": "code_execution_result",
  "stdout": "mean = 4.2\n",
  "stderr": "",
  "return_code": 0,
  "content": [
    {"type": "code_execution_output", "file_id": "<file id>"}
  ]
}
```